An IT trainer is preparing a slide for new staff who keep mixing up Claude's features. He needs a short phrase for what each one actually gives Claude.

The comparison table in Anthropic's "Skills explained" guide, dated March 5, 2026, has a row for this. Skills, folders of instructions, scripts and resources, provide procedural knowledge. Prompts, the natural-language instructions typed in a conversation, provide moment-to-moment instructions. Projects, workspaces with their own chat histories and knowledge bases, provide background knowledge. Subagents, specialized assistants with their own context windows, provide task delegation. MCP, the Model Context Protocol, provides tool connectivity. On his slide, a colleague who wants Claude to know how to do something is pointed to Skills, while one who wants Claude connected to a tool is pointed to MCP.